Before adding an Indian Railways helper to Claude, a retired teacher wants to know what she must sign up for, where her saved journeys are kept, and how to undo the link later. For the RailCore connector, the sign-in uses a RailCore account. She does not need one in advance, because the account can be created during sign-in.

Saved trips, train watches and preferences belong to that RailCore account. Ending the connection is possible at any time and is done on railcore.tech. She opens Account, then Sign-in and security, then Connected apps, and disconnects Claude there.